# Annotated commit history: a week of Anthropic Terraform provider refactoring

This sample history shows how one team sequenced its changes.

**`a1` Declare the provider in the new `identity` module.** The module holds Anthropic resources, so its own `required_providers` block gets `source = "anthropics/anthropic"`. Before this commit, `terraform init` failed while searching for `hashicorp/anthropic`.

**`a2` Move resources into the module.** Their addresses change, so `moved` blocks record the new ones and nothing is archived.

**`a3` Stop managing the sandbox workspace.** A `removed` block with `lifecycle { destroy = false }` releases it from Terraform without archiving it.

**`a4` Guard the main workspace.** It gains `lifecycle { prevent_destroy = true }`, the setting for anything that a mistaken plan must never archive.

**`a5` Revert the workspace type change.** A `moved` block from `anthropic_workspace` to `anthropic_beta_workspace` stopped the plan with `Unable to Move Resource State`, because `moved` can't change a resource's type. The team will follow the steps on the `anthropic_beta_workspace` reference page in the Terraform Registry.

**`a6` Prepare the CI service account for a rename.** Renaming replaces a service account, and a federation rule targets this one. The commit adds `lifecycle { create_before_destroy = true }`, so Terraform will create the new account and update the rule before archiving the old account.

**`a7` Set `deletion_protection = false` on the account.** This is applied by itself. A protected resource can't be destroyed or replaced until that change has had its own apply.

**`a8` Change the account's name.** The apply performs the replacement.

**`a9` Set `deletion_protection = true`.** A last apply restores protection on the replacement account.